Inside a Claude API `search_result` block, `content` is an array whose every item must be a text block. Each item needs `type` set to `"text"` and a `text` string that is not empty:

```json
"content": [
  {"type": "text", "text": "The actual content of the search result..."}
]
```

Search results, which give Claude developer material to cite, are text only. Images and other media are not supported in this array.